The **Control subject**, shown in Claude Tag's **Connect a gateway** dialog, is the token subject of a reserved test agent in the organization. The console's connection check for a Federated agent access gateway presents an identity token for this agent. The gateway has two obligations toward it: answer that token with a 2xx status so the check can pass, and grant that subject no access.